Multiplayer AI is where many teams are heading as agents become more capable, according to the Claude Academy course "Building Effective Human Agent Teams (Beta)". These teams are leaving single-player AI, in which AI is a trusty assistant for tasks. The course says the change looks a lot less like "donning an AI super suit" and more like building a human-agent team. It adds that building such teams requires intention and skill.